**Forum answer: "Is Claude's citations feature worth it, and will it run on my setup?"**

> I call `claude-haiku-4-5-20251001` on Amazon Bedrock and prompt it to copy supporting quotes from product spec sheets. Would the built-in citations feature change anything, and is it limited to the newest models?

Your setup is covered. Citations, which returns the document passages supporting each claim, is stable rather than beta, and all active Claude models support it. The list includes your `claude-haiku-4-5-20251001` along with `claude-opus-4-5-20251101`, `claude-haiku-5-5`, `claude-sonnet-5-6`, `claude-opus-5-6`, `claude-mythos-5-2` and `claude-fable-5-2`.

Platform support is stable on Amazon Bedrock and Amazon Bedrock (bedrock-runtime). The same status holds for the Claude API, Claude Platform on AWS, Claude Models on Google Cloud (Anthropic managed and Google managed) and Microsoft Foundry. The feature is ZDR (zero data retention) eligible, subject to restrictions on Covered Models.

Compared with your prompt, three things differ:

1. **Reliability.** The API itself parses citations into set response formats and pulls `cited_text`, the quoted passage, directly. As a result, every citation is guaranteed to be a valid pointer into the documents that you provided.
2. **Cost.** Your prompt asks for direct quotes, which is the case in which savings are possible: `cited_text` does not count toward output tokens. Savings are not promised, and input tokens rise slightly once citations are enabled.
3. **Quality.** In Anthropic's evaluations, the feature was significantly more likely to cite the most relevant quotes than approaches based purely on prompting.

Check one thing before switching. Citations cannot be combined with structured outputs: enabling them on a document while also sending `output_config.format` returns a 400 error.